**Q: To be safe, I was going to copy my schema details into both SKILL.md and a references file. Any harm in that?**

A: The skill-creator skill in Anthropic's financial-services repository advises against it: information should live in either SKILL.md or references files, not both. For detailed information it prefers references files, the documentation in a skill's `references/` folder, unless the material is truly core to the skill. SKILL.md should keep only essential procedural instructions and workflow guidance, while detailed reference material, schemas and examples move to references files. The stated reason is that SKILL.md stays lean and the information stays discoverable without hogging the context window. Your schema details should go in the references file alone.